**Which field answers which question in the Claude Code Usage Report**

An engineering manager's questions about Claude Code map to different parts of the same response. The data comes from one beta Claude API call, in which the key is sent as a bearer token and the `anthropic-version` header may be left out because it is optional here:

```bash
curl -G https://api.anthropic.com/v1/organizations/usage_report/claude_code \
    -H 'anthropic-version: 2026-10-21' \
    -H "Authorization: Bearer $ANTHROPIC_API_KEY" \
    -d 'starting_at=2026-07-01'
```

**Do developers keep what Claude Code proposes?** Use `tool_actions`. It is a map keyed by tool type, with keys such as `edit_tool`, `multi_edit_tool`, `notebook_edit_tool` and `write_tool`. Under each key, `accepted` is the number of tool action proposals that the user accepted and `rejected` is the number turned down. Dividing `accepted` by the sum of the two gives an acceptance rate for that tool.

**How much code did Claude Code change?** Use `core_metrics.lines_of_code`, whose `added` and `removed` values total the lines across all files.

**How much of the work became commits and pull requests?** Use `commits_by_claude_code` and `pull_requests_by_claude_code` in `core_metrics`. They count git commits and pull requests created through Claude Code's commit and PR functionality.

**How often is it started?** Use `num_sessions`, also in `core_metrics`, for the distinct sessions initiated by the user or API key that the record describes.

**Is the work done locally or remotely?** Use `is_remote`. It is true for usage from remote Claude Code sessions, for instance Claude Code on the web. Because remote and local usage arrive as separate rows, grouping by this boolean lets any of the measures above be compared between the two.